**Q: Where do the GitHub calls, git pushes, health checks and AWS resources live in riv2025-long-horizon-coding-agent-demo?**

Anthropic's archived re:Invent 2025 demo spreads them over several supporting files:

- `src/github_integration.py` wraps the GitHub API. It posts comments, manages labels, uploads screenshots, and creates and updates issues.
- `src/git_operations.py` contains the commit and push logic, including periodic commits to the `agent-runtime` branch.
- `src/cloudwatch_metrics.py` provides heartbeat metrics for health monitoring.
- `infrastructure/lib/claude-code-stack.ts` is the AWS CDK stack that defines ECR, S3 buckets, CloudFront distributions and IAM roles.

Management commands are all in the `Makefile`, with targets such as `launch`, `reset`, `deploy-infra` and `show-config`.